**Pairing session: making a Claude API autocomplete feature cheaper**

Two developers looked at this TypeScript SDK call, which was failing.

```typescript
const response = await client.messages.create({
  model: "claude-opus-5-6",
  max_tokens: 16000,
  cache_control: { type: "ephemeral" },
  thinking: { type: "disabled" },
  system: `Time: ${Date.now()}\n${styleGuide}`,
  messages,
});
```

**Priya:** I turned thinking off to save tokens, and now I get a 400.

**Tom:** On Claude Opus 5.6 thinking is always on. Claude Sonnet 5.6 and Claude Opus 5.5 work the same way. `{ type: "disabled" }` is rejected at every effort level.

**Priya:** Could I cap it with a small thinking budget?

**Tom:** A budget also returns a 400 on those three models. Either drop `thinking` or send `{ type: "adaptive" }`, which is equivalent. Depth is set with `output_config.effort`.

**Priya:** What do I get if I don't set it?

**Tom:** `medium` on those three. Claude Opus 5 is different and defaults to `high`. The accepted values are `low`, `medium`, `high`, `xhigh` and `max`, so try `low`.

**Priya:** You're also frowning at my system prompt.

**Tom:** Prompt caching needs an identical prefix, and `Date.now()` changes it. You would see `response.usage.cache_read_input_tokens` stuck at zero on repeated calls, the sign of a silent cache invalidator. A UUID in the system prompt, non-deterministic key ordering or a varying tool set would cause the same symptom.

They settled on this version:

```typescript
const response = await client.messages.create({
  model: "claude-opus-5-6",
  max_tokens: 16000,
  cache_control: { type: "ephemeral" },
  output_config: { effort: "low" },
  system: styleGuide,
  messages,
});
```